**Three destinations for conversation data**

A configured regional endpoint, the local disk, and an OpenTelemetry collector if you set one up are the places conversation data goes, with each inference request traveling straight from the user's machine to the endpoint. That flow belongs to Claude Desktop on third-party (3P), the mode that uses your own inference provider, on Amazon Bedrock or Google Cloud's Agent Platform. Some choices widen it. An SSH remote session host also handles its sessions' content, and configured remote MCP servers receive data. Anthropic gains access to prompts and responses if data sharing is turned on for a model on Google Cloud's Agent Platform.